**Our Claude Code policy denies sandbox reads of `~/.ssh`. What stops a dev from undoing that with `allowRead`?**

The key for that is `sandbox.filesystem.allowManagedReadPathsOnly`. Claude Code normally adds entries from an engineer's own settings to a managed list, so include this in the managed settings that your platform team deploys:

```json
{
  "sandbox": {
    "enabled": true,
    "filesystem": { "allowManagedReadPathsOnly": true },
    "credentials": {
      "files": [ { "path": "~/.ssh", "mode": "deny" } ]
    }
  }
}
```

When it is `true`, an `allowRead` entry in an engineer's own settings can't reopen the paths that the managed settings deny. Writes are a different matter: `sandbox.filesystem.allowWrite`, which lets sandboxed commands write to more paths, has no managed-only lock, and engineers can still change it.